**Q: I was just made an owner of our parent organization in Claude, so I assumed I could sign in to any of our subsidiaries' Claude organizations. It isn't letting me. Is something broken?**

Nothing is broken. In Claude's centralized management (in beta on Enterprise plans), a parent organization owner or admin role covers the company-level console at admin.claude.com. It doesn't make you a member of any child organization, the individual Claude organizations under the parent, and it doesn't let you sign in to them. If you need to work inside one, you have to be added to it like any other user.

For oversight, there is another route: parent owners and admins can audit configuration and view compliance data across child organizations through the API.